# Self-test: defining and instructing an agent in Claude Managed Agents

Read this Python SDK call for Claude Managed Agents (beta), where `client` is an `Anthropic()` instance, then answer the questions.

```python
agent = client.beta.agents.create(
    name="Coding Assistant",
    model="claude-opus-5-6",
    system="You are a helpful coding assistant. Write clean, well-documented code.",
    tools=[{"type": "agent_toolset_20260401"}],
)
```

**1. What three things does this agent define?**
It sets the model (`claude-opus-5-6`), the system prompt and the tools available to it.

**2. Which two values can you print from the result?**
The returned object has `agent.id` and `agent.version`.

**3. The `tools` list has one entry. Does the agent get one tool?**
No. The type `agent_toolset_20260401` enables the prebuilt agent tools, among them bash, file operations and web search.

**4. The agent will write short scripts that never touch the web. What should change?**
An agent should hold only the tools it needs, so web search and web fetch should be disabled. Each gets an entry in `configs`:

```python
{
    "type": "agent_toolset_20260401",
    "configs": [
        {"name": "web_search", "enabled": False},
        {"name": "web_fetch", "enabled": False},
    ],
}
```

**5. How does the user's actual task reach the agent?**
It goes to a session, a running instance of the agent within an environment, as a `user.message` event. Send it after the session's event stream is open:

```python
client.beta.sessions.events.send(
    session.id,
    events=[
        {
            "type": "user.message",
            "content": [{"type": "text", "text": "Write a script that sorts a list."}],
        },
    ],
)
```

The `events` argument is a list, and the message's `content` is a list as well.